Near-misses are test queries that share keywords or concepts with an Agent Skill but actually need something different. They are the most valuable kind of should-not-trigger eval query, meaning a prompt labeled as one on which the agent should leave the skill unloaded. A near-miss tests whether the skill's `description` is precise, not just broad.